Priya maintains a payments API. Her team already keeps a security checklist and a list of API conventions in two Markdown files, and she has been pasting both into the one file that steers automated pull request reviews. The pasted copies keep drifting from the originals.

Claude Code's Code Review can pull those files in itself. `REVIEW.md`, at the repository root, holds review-only instructions. To include another file, Priya adds a line containing only `@` and the file name:

```markdown
# Review instructions

Report at most five Nits per review.

@review-security.md
@review-api.md
```

She saves both files at the root, beside `REVIEW.md`. When Code Review reads `REVIEW.md` from a protected branch, it puts each file's contents in place of its `@` line, so the rules apply as part of `REVIEW.md`. The same technique helps when `REVIEW.md` simply grows long.